A QA engineer is writing up notes on a single failing step in a pipeline and wants everything about it in one place: its details, its output, how much compute it used, what files it made and how its tests went.

In CircleCI such a step of work is a job, and the CircleCI connector for Claude has five job-level tools:

- `get_job`
- `get_job_logs`
- `get_job_resource_usage`
- `list_job_artifacts`
- `list_job_tests`

Their names line up with her list: the job itself, its logs, its resource usage, its artifacts (the outputs a build produces) and its tests. The tools are provided by the CircleCI MCP Server, which CircleCI hosts remotely, and she reaches them by asking Claude about the job.